**Q: I'm new to preserved thinking. Is there a flag that makes the Claude API reject a request when the model can't read an earlier thinking block?**

There isn't one. The test involved is the model check, which asks whether the model handling the request reads `thinking` blocks from the model that produced them. It has no error setting. When a block fails it, the API drops that block from the call and the request goes ahead.

Replaying Claude Fable 5.1's blocks to Claude Opus 5 shows this: as of 2026-09-03 the request returns 200 without that reasoning. With the beta header on, each dropped block is reported with `"type": "thinking_dropped"` and `"reason": "model_binding_mismatch"`, so your own code can look for those entries.